Some sessions of a garden-design assistant fail the moment the worker claims them, while others run normally. The failing ones share a trait: they attach a memory store holding notes about each client's plot.

The assistant runs on Claude Managed Agents with a self-hosted sandbox, so the company's own worker executes its tools. Every claimed work item carries a `secret`, a per-session credential that lets the worker mount the session's memory stores. When it is not passed to the item handler, sessions with memory stores fail at claim time. Always forward it:

- Python `handle_item`: `work_secret=work.secret`
- TypeScript `handleItem`: `workSecret: work.secret`
- Go `HandleItem`: `WorkSecret: item.Secret`

```python
await client.beta.environments.work.worker(workdir="/workspace").handle_item(
    work_id=work.id,
    environment_id=environment_id,
    session_id=work.data.id,
    environment_key=environment_key,
    work_secret=work.secret,
)
```

The secret should never be logged.